**Q: I manage our Anthropic organization with Terraform. Is there a way to see how Claude is configured in one of our Slack channels?**

Yes, if the channel is set up for Claude Tag. The Anthropic Terraform provider has a data source named `anthropic_beta_claude_tag_slack_channel` that reads such a channel. It returns the settings that the channel itself stores or, with the `include_inherited` argument, the settings that apply in the channel.

```hcl
data "anthropic_beta_claude_tag_slack_channel" "example" {
  id                = var.channel_id
  include_inherited = true
}
```

Here `var.channel_id` is your own variable holding the channel's identifier, which starts with `slch_`. The provider is in public beta, and Anthropic notes that there may be breaking changes that require updates to your configuration.